Zoom OAuth scopes are the permission strings that limit what an app can do through Zoom's APIs. The OAuth skill of the partner-built Zoom plugin, found in Anthropic's knowledge-work-plugins repository on GitHub, describes two types of them. Classic scopes look like `meeting:write:admin`. Granular scopes are newer and look like `meeting:write:meeting:admin`. The skill marks both types as active, so the arrival of the Granular type has not retired the Classic one.